**Distinguishing individuals inside one company customer**

When a platform building on Claude has a company as its end customer, all of that company's people share a single user profile, since profiles are created one per end customer. A platform that wants to distinguish those individuals keeps the one company profile and can also send an opaque identifier for the person. That extra identifier goes in `metadata.user_id`.